**Is the agent still working? Reading session status in Python**

After interrupting an agent in Claude Managed Agents (beta), a program has to know when the session has gone from `running` to `idle`, because archiving and deleting are refused while it runs. Fetching the session and looking at its status answers that. With the Python SDK, the fetch is `client.beta.sessions.retrieve`, called with the session's ID, and the value is on `.status`.

```python
retrieved = client.beta.sessions.retrieve(session.id)
if retrieved.status == "idle":
    print("Session is waiting for input")
```